A bakery franchise's only developer has an afternoon to gather claude.ai project IDs and no wish to enable another API. A file export does the job, provided her role can view spend by project.

1. In claude.ai, open the spend by project or tag page under **Organization settings** (https://claude.ai/admin-settings/usage/projects).
2. Group by project and choose a period, up to the last 30 days.
3. Select **Export CSV** and read the **Project ID** column.

The file includes classic projects and projects in the new projects experience, as long as they had spend in that period. Any project that isn't open to the whole organization appears as **Private project** in place of its name. The IDs are what the project tag endpoints (beta, header `ce-project-tags-2026-10-09`) need.